Two weeks of planned posts, illustrated with product shots pulled from a business's own store and complete with captions, is what Claude can assemble for an owner who wants to keep signups high. The whole calendar is submitted for the owner to approve. Anthropic lists this as the marketing workflow, titled "Run your marketing," in Claude for small business.